On a new workstation, systems administrator Dana presses `Ctrl+Enter` in Claude Code to push her waiting messages to Claude immediately. Nothing is sent early. Her draft simply joins the list of queued entries, as if she had pressed `Enter`.

The cause is the terminal. Terminals that don't report extended keys deliver `Ctrl+Enter` to Claude Code as plain `Enter`, and pressing `Enter` while Claude is working queues the draft.

Dana should press `Ctrl+X Ctrl+S`, which works in any terminal. Both keys are bindings of the same action, `chat:sendNow`, which sends queued messages right away with any typed draft queued behind them. Sending queued messages this way requires Claude Code v2.1.275 or later. In shell mode, where input begins with `!`, send-now only queues the command.